**Connector Request Blocks on enabled connectors**

A Connector Request Block stops an organization's members from asking for one directory connector, and the Claude API's Set Connector Request Block endpoint creates it. One timing rule applies: if the organization has enabled the connector, the block takes effect once the connector is removed, not at the moment it is set. Connector Request Blocks belong to the Connectors API, a beta feature available to Claude Enterprise organizations only.